When only one Slack channel or workspace needs a plugin or skill in Claude Tag, open that place's page, click **Add** under **Claude's access**, and choose **Plugin** or **Skill**. The dialog offers items already on the **Skills and plugins** tab. Finding anything else in the organization's library requires being an Owner, or a Claude Tag admin with a custom role that has **Libraries** at **Can view** or **Can manage**. Those people search by name, and matches are under **More from your organization's library**.